**One "too big" banner for three different problems**

A shipping company's voyage-log analyzer shows the same "file too big" banner whenever Claude Platform rejects something over size, and the crews can't tell what to fix. The Files API actually reports three separate size conditions, and the app can handle each on its own:

| Status | Cause |
| --- | --- |
| 413 | One file exceeds the 500 MB limit |
| 400 | The organization has reached its 1 TB storage limit |
| 400 | The file is larger than the context window |

The 413 concerns a single log. The storage error concerns everything the organization has stored, so deleting unneeded files is the remedy. The context window error concerns using the file: a 500 MB plain text log stays within the per-file limit, yet a `/v1/messages` request that uses it fails. Since two cases share status 400, the status code alone can't separate them.